**Q: My pipeline needs a weather lookup every time, but Claude Opus 5.6 won't let me force the tool. What's the workaround?**

Keep `tool_choice` at `auto`, the default, and write in the prompt when the tool should be used. This isn't a guarantee: Claude Opus 5.6 might still answer without calling the tool, so look for a `tool_use` block (the content block that carries a tool call). With the Python SDK, where `weather_tool` is your `get_weather` definition:

```python
import anthropic

response = anthropic.Anthropic().messages.create(
    model="claude-opus-5-6",
    max_tokens=1024,
    tools=[weather_tool],
    messages=[{"role": "user", "content": "Use get_weather to check the weather in Paris."}],
)
calls = [block for block in response.content if block.type == "tool_use"]
if not calls:
    print("No tool call in this response")
```

The same approach applies to Claude Opus 5.5, Fable 5.2 and 5.1, Mythos 5.2 and 5.1, and Sonnet 5.6 and 5.5, which also reject forced calls.